**Why use custom slash commands in the Claude Agent SDK**

Custom slash commands, the prompt templates that users trigger with shorthand such as `/budget-impact`, fit questions that come up again and again. A chief of staff agent for a startup, for instance, handles recurring executive questions. With a command in place, users run a prompt that has already been vetted and no longer retype a complex one each time, which improves consistency and standardization.